A grocery chain is moving its shelf-restocking agent off an in-house model gateway and onto Microsoft's cloud. The developer plans to register a just-released Claude model in the same place he always did under the gateway.

That place changes with the provider. A self-hosted Claude Managed Agents server names a model newer than its release in one of two settings, depending on `inference.provider`:

| `inference.provider` | Model calls go to | Setting for the newer model |
| --- | --- | --- |
| `vertex` | Claude Models on Google Cloud (Google managed) | `model_id_overrides` |
| `foundry` | Microsoft Foundry | `model_id_overrides` |
| `gateway` | A model gateway that you run | `model_map` |

Under `foundry`, he therefore adds the model to `model_id_overrides`. If the chain's Foundry account uses the Claude API ID for the model, he maps that ID to itself. A restart of the servers follows the edit.